An IT administrator is preparing a fresh laptop for a contractor who will compile Zoom's example video programs on Monday. She needs a list of what to install beforehand. The Zoom plugin's samples reference names three prerequisites for building the Zoom Video SDK Windows samples. The first is Visual Studio, in either the 2019 or the 2022 version. The second is the Windows SDK at version 10.0.19041.0 or later. The third is the Zoom Video SDK itself, which is downloaded from the Marketplace. She installs Visual Studio 2022, confirms that the Windows SDK version is at least 10.0.19041.0, and downloads the Zoom Video SDK from the Marketplace so that the contractor has all three items.